**Beginner here. I see both `Stream` and `MessageStream` in the `anthropic` Python SDK 1.x. Aren't they two names for one thing?**

They are separate types, and the call that created the stream decides which one you hold.

- A raw stream from `create(stream=True)` is an `anthropic.Stream`, or `AsyncStream` in async code.
- An object from the `client.messages.stream()` helper is an `anthropic.lib.streaming.MessageStream`, or `AsyncMessageStream` in async code.

The difference shows up in type checks, where `isinstance` has to name the class matching the stream's origin:

```python
import anthropic
from anthropic.lib.streaming import MessageStream

isinstance(x, anthropic.Stream)   # raw create(stream=True) stream
isinstance(x, MessageStream)      # client.messages.stream() object
```

Testing a helper object against `anthropic.Stream` gives `False` in 1.x, so keep `Stream` only for values that really are raw streams.